**Q: My rule of thumb is that a million tokens holds about 750,000 words. Can I use that to size documents for Claude Sonnet 5.6?**

That estimate is too generous for Claude Sonnet 5.6. The 750k-word figure describes models that came before the current Claude tokenizer, which was introduced with Claude Opus 4.7. On the current tokenizer, 1M tokens is roughly 555k words, or about 2.5M Unicode characters.

A 700k-word collection illustrates the gap: it fits under the old estimate but exceeds the roughly 555k words of the current one. The related figure of 200k tokens being roughly 150k words matches the older ratio. All of these are approximations, so leave headroom when sizing input for a 1M-token context window.